**Rendering a coordinator's conversation as a two-sided chat**

Picture a viewer that draws a Claude Managed Agents (beta) multiagent session as a chat, with the primary agent on one side and subagents on the other. Tasks and follow-ups going out need a recipient label, found in `to_agent_name` and `to_session_thread_id` on `agent.thread_message_sent`. Reports and questions coming in need a sender label, found in `from_agent_name` and `from_session_thread_id` on `agent.thread_message_received`. The message body for either bubble comes from `content`. These meanings apply when the viewer reads the primary stream, `/v1/sessions/{session_id}/events/stream`.